A channel's own Bundle is only loosely controlled by Claude Tag read-only mode. Claude Tag Bundles give Claude access through contents such as repositories, plugins, and credentials. For a channel's own Bundle, people who can edit the channel may change those contents, in addition to organization owners and Claude Tag admins. People can also attach, detach, and delete it wherever it is attached. These changes can affect what Claude can use in a channel. The Claude Tag API is in beta and available to Claude Enterprise organizations only.